So that an advisor isn't asked again next session which system is authoritative for a household, Claude hands over a sentence to paste into Settings → General → Instructions for Claude: "For the [household] household, treat [system] as the book of record for [data type]. Don't ask me to choose again for this household." The pasting is the advisor's job, since those settings are beyond Claude's ability to write. Making this offer after the advisor picks a book of record is an instruction in the `pre-meeting` skill of Anthropic's Claude for Financial Advisors plugin.